**Field tools in the Fibery plugin**

The Fibery plugin for Claude includes two sets of tools that deal with fields in a Fibery workspace. One set creates fields:

```
create_primitive_fields
create_relation_fields
create_formula_field
create_multi_select_fields
create_files_fields
```

The other set converts fields:

```
convert_date_fields
convert_formula_field
convert_number_fields
convert_relation_fields
convert_select_fields
```

All ten names appear in the tool list on the plugin's Claude marketplace page. Formula fields and relation fields each have both a creation tool and a conversion tool.